`organizationPluginsUrl` is an example of a setting that can be left in place past its deprecation date. In third-party (3P) deployments, Claude Desktop v4.16336.0 (2026-11-03) changed such settings to be ignored instead of raising an error. A device profile that holds only settings of this kind no longer locks local settings, and no longer sets aside the Admin Console's configuration. The retention periods in that configuration then delete idle sessions for good.